**`result.type` in a telemetry destination test**

`result.type` holds the outcome of a call to the Claude API endpoint `POST /v1/organizations/telemetry_destinations/{destination_id}/test`. Its value is `success` or `failure`. This field is the one to read, because the endpoint responds with HTTP 200 in both cases: when the destination answered the test span with a 2xx status and when it did not. Code that checks only the HTTP status would treat an undelivered span as delivered.